**Our Claude Console has dozens of API keys named "test" and "key2". How should we look after them?**

Start by giving API keys and workspaces meaningful names and descriptions. Then adopt three habits: monitor each key's usage, audit its `expires_at` value (the time it expires, or `null` when it has no expiration), and rotate keys periodically.

The Admin API handles renaming, shown here with the Python SDK:

```python
import anthropic

client = anthropic.Anthropic()

api_key = client.organization.api_keys.update(
    "apikey_01Rj2N8SVvo6BePZj99NhmiT", name="Search indexer production"
)
```

Rotation needs a manual step, since the Admin API can only read, rename and change the status of existing keys. Create the replacement in the Claude Console, then set the old key to `status="inactive"`.